The invoice for a hotel concierge bot shows some input billed above the $5 per million tokens its developer expected from Claude Opus 4.7. The bot reuses a 100,000-token property guide through prompt caching, which stores prompt content so later requests can read it cheaply.

The higher lines are cache writes. For Claude Opus 4.7:

| Operation | Price / MTok | 100,000-token guide |
| :---- | :---- | :---- |
| Base input | $5 | $0.50 |
| 5-minute cache write | $6.25 | $0.625 |
| 1-hour cache write | $10 | $1.00 |
| Cache read | $0.50 | $0.05 |

MTok means one million tokens. Storing the guide costs more than sending it normally, and the savings arrive on reads, which Claude Opus 4.7 bills at 10% of its base input price. That percentage varies by model, so it should be rechecked after any model change.